Product descriptions on a furniture catalogue site were appearing under the wrong items: the sofa had the lamp's text. The Ruby developer had sent all the requests to Claude in one bulk job and paired the first answer with the first product, the second with the second, and so on.

With Message Batches in the Claude API Ruby SDK, results arrive in any order, so position says nothing about which request an answer belongs to. The link is `custom_id`, the label set on each request when the batch is created and returned on every result entry. Using a product identifier as the `custom_id` and keying by `entry.custom_id` fixes the mismatch:

```ruby
results_by_product = {}
client.messages.batches.results_streaming(batch.id).each do |entry|
  results_by_product[entry.custom_id] = entry.result
end
```

The catalogue then looks up each product's result by its identifier.